`ant beta:sessions archive` frees workers on the self-hosted Claude Managed Agents Docker Compose stack when all 10 are taken. First print the session ID behind each sandbox container in the Compose terminal:

```bash
docker ps --filter label=cma-server.sandbox --format '{{.Label "cma-server.session"}}'
```

Then, in the terminal where the `ant` CLI points at the server, archive each listed session that isn't in use:

```bash
ant beta:sessions archive --session-id <session-id>
```

The waiting session is absent from the list because it has no container yet. Its tool call finishes when a worker takes the session.